**Comparison: the CDN and npm builds of the Zoom Meeting SDK for web**

The Zoom plugin's `build-zoom-meeting-sdk-app` skill, in the anthropics/knowledge-work-plugins repository, warns that the two web distributions of the Meeting SDK have different APIs.

| | CDN | npm |
|---|---|---|
| Artifact | `zoom-meeting-{ver}.min.js` | `@zoom/meetingsdk` |
| Object | `ZoomMtg` | `ZoomMtgEmbedded` |
| View | Client View (full-page) | Component View (embeddable) |
| API style | Callbacks | Promises |

The skill's quick start demonstrates the CDN column with version 3.1.6. It takes react, react-dom, redux, redux-thunk and lodash from `https://source.zoom.us/3.1.6/lib/vendor/` and then loads `https://source.zoom.us/3.1.6/zoom-meeting-3.1.6.min.js`. A comment in that example says to use npm instead for `ZoomMtgEmbedded`.

The callback style shows in the order of calls. After `ZoomMtg.preLoadWasm()` and `ZoomMtg.prepareWebSDK()`, the page calls `ZoomMtg.init()` with these options:

```javascript
leaveUrl: window.location.href,
patchJsMedia: true,
disableCORP: !window.crossOriginIsolated,
```

`ZoomMtg.join()` is then called from within the `success` callback of `init`, so the join waits for initialization to succeed.

The skill also gives a layout fix for Client View, for use if the toolbar falls off screen. The element `#zmmtg-root` is given `position: fixed`, a width of `100vw` and a height of `100vh`, and is shrunk with `transform: scale(0.95)` and `transform-origin: top center`. Every declaration is marked `!important`. The rule also includes `z-index: 9999`, which the skill describes as critical for single-page apps (React, Next and the like), so that an app shell or overlay does not cover Zoom's interface.